Marisol runs a small catering business and keeps her client bookings and supplier lists in Zite. She already uses Claude to draft menus and emails, and she wonders whether Claude can also work with the data she keeps in Zite.

The Claude marketplace on claude.com has a listing for this. Zite appears there as a plugin, at https://claude.com/marketplace/plugins/zite, with the tagline "Manage and query your Zite data". That line names two kinds of work: managing the data and querying it. The listing offers an "Add to Claude" link, which opens in a new tab. Marisol's starting point is therefore to open the Zite page in the Claude marketplace and follow "Add to Claude".